Refusal of a claude.ai upload means the file isn't stored by Anthropic and that upload never goes to Claude. An organization's AI security server triggers this by returning `deny` to a file check, an Inference hooks feature in beta for Claude Enterprise; returning `allow` lets the file continue normally. The refusal concerns that upload only. Where the app has read a plain text or code file itself and sent its text with the message, the text might still get through.